During an outage at an events company, Nadia, the engineer on duty, notices that Claude is in `incident-login` but doesn't have the repositories it had in last week's channel. An outside contractor is in this one as a Slack guest.

The guest explains the difference. In Claude Tag on-call, available on the Team and Enterprise plans, a channel-name prefix like `incident-` has Claude join matching public Slack channels. By default, a matching channel gets the on-call's connections, repositories, and skills once Claude is in it, on two conditions: the channel has no guests, and it isn't shared with another workspace or organization. Nadia's channel fails the first condition.

A separate rule covers channels where Claude does no work at all: Claude doesn't work in channels that the organization has turned off or blocked by name.